Nadia, new to the operations team, has just run `gpg --verify` with `--assert-signer` on the Claude installer for their disconnected Ubuntu machines. The output mixes a success message with a warning about trust, and she doesn't know whether to continue.

For the offline `.deb` of Claude Desktop on third-party (3P), she goes on only if `gpg` prints both of these lines:

```text
gpg: Good signature from "Anthropic Claude Code Release Signing <security@anthropic.com>" [unknown]
gpg: asserted signer '31DDDE24DDFAB679F42D7BD2BAA929FF1A7ECACE'
```

One line without the other isn't enough. The warning that the key isn't certified with a trusted signature is expected, and she can ignore it. A message that the key is revoked or expired is different: in that case she stops. After a pass, she still confirms the package's version and architecture with `dpkg-deb`, since the signature doesn't identify which package the file is.